**Questions and answers: does detaching storage fix an Update Workspace error?**

These answers concern the Claude API's beta Update Workspace endpoint, POST `/v1/organizations/workspaces/{workspace_id}`, and External Storage, the resource that can receive a Workspace's safeguards data or its transcript copies.

*How do I know which storage error I hit?*
The response body carries the endpoint's own code in `error.details.error_code`. Both errors below use HTTP status 400, so the status alone does not separate them. The failure may instead be one of the general HTTP errors that any Claude API method can return.

*I received `storage_attach_limit_reached`, yet little storage is attached right now. Why?*
The limit is counted over the Workspace's lifetime, and it is 100 different External Storage resources. A resource you detached earlier stays in the count until it is deleted.

*What does `storage_profile_still_required` mean?*
The storage in your request is bound to one user profile, and other storage tied to the Workspace is bound to a different one. That other storage is either attached now, or it is active or draining storage that the Workspace once had for safeguards data.

*Will detaching the older storage clear that error?*
It depends on what the storage was for. Detaching storage that the Workspace uses only for transcripts clears the error. For safeguards storage, detaching has no such effect.

*What do I do when safeguards storage is the cause?*
Use a new Workspace instead.